Linking partial text to its finished message is a matter of one shared value in Claude Managed Agents live previews. If the buffered `agent.message` has the ID `sevt_01abc...`, that same string appeared earlier in `event_start.event.id` and in each `event_delta.event_id`. A client should not look for a separate `id` or a `processed_at` on the preview events, because `event_start` and `event_delta` have neither.